**Comparing the Review Scopes of /coderabbit:review**

The CodeRabbit plugin for Claude Code reviews code changes through this command:

```
/coderabbit:review
```

The command supports several scopes. A scope decides which changes are put in front of the reviewer, and the options follow Git's own distinctions: a committed change has been recorded in the repository's history, while an uncommitted change has not.

| Scope | What is reviewed | Example situation |
|---|---|---|
| All changes | Every change, committed or not | A developer wants one pass over everything altered |
| Committed only | Changes already committed | Recorded work needs checking while drafts are left aside |
| Uncommitted only | Changes not yet committed | Fresh edits need a look before a commit |
| Against a branch | A comparison with a specific branch like `main` | A feature branch is checked against `main` |

Scope settles what gets reviewed, and the plugin's method settles how. CodeRabbit's analysis in Claude Code is context-aware. It relies on AST parsing, which reads code as an abstract syntax tree (a structural representation of the program), and on codegraph relationships, the links among pieces of a codebase.

After a review, the plugin can go further than reporting. When code generation instructions are available, it can apply the recommended fixes automatically. That ability depends on those instructions being present.